**Printing only Claude's words from a Python `query()` call**

Showing just the text Claude wrote, instead of whole message objects, takes two type checks in the Claude Agent SDK for Python. First, keep only the messages from `query()` that are assistant messages. Second, walk through `message.content` and print `block.text` for the text blocks. The two types to test with `isinstance` are `AssistantMessage` and `TextBlock`, both imported from `claude_agent_sdk`.

```python
from claude_agent_sdk import query, AssistantMessage, TextBlock

async for message in query(prompt="Tell me a joke"):
    if isinstance(message, AssistantMessage):
        for block in message.content:
            if isinstance(block, TextBlock):
                print(block.text)
```